Marisol joins the on-call rotation for her company's build pipelines next week and wants to see in what order an investigation might run. The fictional test fixture INC-2031 in the On-Call Kit (GitHub repository anthropics/oncall-kit) shows a sequence for a CI (continuous integration) incident.

The responder first scopes the problem, comparing the failure rate by pipeline over 6 hours against the previous day:

```
sum(ci.test.failures) by (pipeline)
```

Next comes a timeline check against the releases feed and merges to `ci/` paths in the last 2 hours. The responder then pulls one full failure log from the log store and reads it whole instead of relying on the summary. After those three steps, the thread states the root cause and the fix. The incident is resolved once metrics are back to baseline, which the fixture marks at +21m.